**When does the environment constrain the web tools?**

*Reviewing three Claude Managed Agents environments: one `limited`, one `unrestricted`, one self-hosted. In which can the agent's search and fetch tools reach anywhere?*

In Claude Managed Agents (beta), the answer depends on each environment's setup:

| Setup | Effect on `web_search` and `web_fetch` |
| --- | --- |
| `limited` networking | `allowed_hosts` applies to both tools |
| `unrestricted` networking | Not limited by the environment |
| Self-hosted | Not limited by the environment |

Only your first environment constrains them, through its `allowed_hosts` list. The other two impose no limit of their own. The agent toolset is a separate control that works in both environment types: it can turn either tool off with `enabled: false` or restrict it with `allowed_domains` / `blocked_domains`.